**From suggested fixes to hands-on edits**

A user writes, "There's a syntax error in my primes.py file. Can you help me fix it?" For `claude-opus-5-6` to work on the file directly rather than only suggest changes, the Claude Messages API request has to offer it a tool for files. In the Anthropic Python SDK, that is this argument to `client.messages.create`:

```python
tools=[{"type": "text_editor_20250728", "name": "str_replace_based_edit_tool"}]
```

The entry enables the text editor tool, an Anthropic-defined, client-side tool whose commands the application runs.